A platform engineer is comparing places to host an AI agent's work and wants to try Modal first, then Vercel, then Daytona. She expects to hunt through each example folder for its own agent definition and worries the comparison will be uneven if each one differs.

In Anthropic's `anthropics/claude-quickstarts` repository, she only needs one folder: `managed-agents/self-hosted-sandboxes/webhook-demo/`. It declares, once, the demo agent and the self-hosted environment shared by the five webhook-started providers: `cloudflare-containers/`, `cloudflare-worker/`, `daytona/`, `modal/` and `vercel/`. All five run the same demo agent against the same environment, which is a work queue that the deployed provider drains. She creates the two resources from `webhook-demo/`, then follows the README of whichever provider she is deploying.